After each trade fair, an exhibition organizer's developer clears out scratch material in Claude Enterprise by asking staff to remove it by hand. He wants a script that lists old items, shows them for approval and then removes them.

Removal through Claude's Compliance API takes a Compliance Access Key with the `delete:compliance_user_data` scope. It applies to user chats, files, projects and code artifacts, and the deletion is permanent.

Since the script both reads and deletes, it should use two keys with separate scopes. The listing step gets a key with `read:compliance_user_data`. The removal step gets another key with `delete:compliance_user_data`. With that split, a leaked read key cannot delete data. The primary owner or an organization owner creates both keys in claude.ai, and the scopes have to be right at creation because they are immutable afterward.